**Fewer advisor consults after a configuration change**

When an executor model starts asking for strategic guidance less frequently, check whether its effort level was reduced, since a lower setting can cut the rate of consults. To pick a level, test several using the models and tasks you really run, once with the advisor available and once without. This interaction concerns effort and Claude Platform's beta advisor tool, type `advisor_20260301`, in which a stronger advisor model supplies that guidance.